A lost-and-found service at an airport keeps a hand-written synonym list so that "rucksack" matches "backpack". The list never ends, and the Python developer wants item descriptions compared by meaning.

Embeddings fit: they are numerical representations of text that measure semantic similarity. Anthropic does not offer its own embedding model, and Voyage AI by MongoDB is one provider that does. Its official Python package installs with one command, and a MongoDB Atlas model API key needs version 0.3.7 or later:

```bash
pip install -U voyageai
```

The code creates a client and passes a list of strings to `embed()`:

```python
import voyageai

vo = voyageai.Client()

texts = ["Blue rucksack with laptop", "Child's yellow raincoat"]
result = vo.embed(texts, model="voyage-4", input_type="document")
```

The client reads the key from the `VOYAGE_API_KEY` environment variable. Besides `model` and `input_type`, `embed()` accepts a few other arguments.